**Q: Changing status for many Zoom Contact Center users in one call is an update, so it should be `contact_center:update:batch_users:admin`. Correct?**

That one is mapped to the write scope instead. The Zoom plugin's granular OAuth scopes reference, in Anthropic's knowledge-work-plugins repository, lists "Batch update user status" under `contact_center:write:batch_users:admin`, the same scope as batch creating profiles. Batch operations in the Contact Center Users API all use `batch_users` scopes:

| Endpoint | Scope |
|---|---|
| Batch create user profiles | `contact_center:write:batch_users:admin` |
| Batch update user status | `contact_center:write:batch_users:admin` |
| Batch update user profiles | `contact_center:update:batch_users:admin` |
| Batch delete user profiles | `contact_center:delete:batch_users:admin` |

The scope you named is the one for batch updating profiles.